Tomás runs a small directory of MCP (Model Context Protocol) servers for game developers. Right now he collects entries by hand, and he wonders whether pulling listings from a central source is something the MCP community actually wants directories like his to do.

It is. A directory that further distributes server metadata is a sub-registry, and the MCP Registry Working Group owns that sub-registry ecosystem alongside the official MCP Registry service, the `server.json` schema and the registry API specification. One of the success criteria in the group's charter is an active sub-registry ecosystem consuming the official registry API. Tomás can therefore feed his directory from the API of the hosted registry at `registry.modelcontextprotocol.io`, whose shape is defined by an OpenAPI spec. The registry supplies metadata only, and it does not rank or choose between servers on anyone's behalf.